Priya tutors students and has not linked any accounting, payment or email tool to Claude. All she has is a spreadsheet export showing which families still owe her, and she assumes that getting help with payment reminders requires setting up integrations first.

It does not. The invoice-chase skill in Anthropic's Small Business plugin works with no connector, meaning no linked tool such as QuickBooks, PayPal or Gmail. The skill describes this path as "No connector at all still works: an AR CSV in, drafted reminders out." An AR CSV is a comma-separated file of accounts receivable, the amounts that customers owe.

Priya provides that file as the input, and Claude returns drafted reminders. With no mail connector, the skill uses its draft-only route, so the reminders come back as copy formatted for her to paste.